**Do deferred tools count when the Claude API decides whether my tools changed under preserved thinking?**

Only once they are referenced. On a model that runs the prefix check, such as Claude Fable 5.1, the API verifies that the content before a replayed `thinking` block is unchanged, and plain tools are compared by name, description and `input_schema`. A tool marked `defer_loading: true` is treated differently: it stays out of that comparison until something references it. Don't read this as a permanent exemption, since it ends at the reference. A plain tool gets no such grace, and adding or removing one mid-conversation is reported as `tool_set_changed`.